The values `interactive` and `managed` in a role's permission list are authentication-method actions. They form one of three groups of actions that a connector-wide permission can hold, alongside the tool-access pair `use` and `always_allow` and the scope action `grant`. The resource kinds that accept all three groups are `connector`, for a single connector, and `all_connectors`. The Claude API exposes them as RBAC Role Permissions through List RBAC Role Permissions, a beta endpoint that serves only Claude Enterprise organizations.